Marcus is a blind backend developer who listens to his terminal through speech output. In Claude Code, ornamental characters cluttered what he heard, the symbols in the conversation record were hard to interpret, and a table placed inside other content lost the link between each cell and its column.

Claude Code 2.1.200 improved screen-reader output in three ways that match these complaints. Decorative glyphs are now hidden. Symbols in the transcript are read as short labels. Nested tables are read as lines that pair each header with its value, in this form:

```
Header: value.
```

With that format, Marcus hears the name of the header directly before the value that belongs to it. These improvements shipped in version 2.1.200, so his installation needs to be at that version or newer.